**`user_profile_id` in the Linked billing authorization request: where does that come from? Python.**

It's the `id` of the user profile that stands for the customer in your organization. Create the profile with the Anthropic Python SDK:

```python
import anthropic

client = anthropic.Anthropic()

profile = client.user_profiles.create(
    name="Example Customer Inc.",
    external_user_details={"reference_id": "cust_2abc3def"},
)

print(profile.id)
```

The printed value looks like `uprof_01HV9Z`. That's what goes in `user_profile_id` when your back end sends the pushed authorization request to `auth.claude.com`. Your own `reference_id` doesn't go there. Store the ID after the first call, since repeating the call creates another profile. Linked billing is part of the Claude Platform OAuth beta, so parameters can change.